**Is there a Claude plugin that can put together a whole website for me?**

Yes, the Claude marketplace on claude.com lists one called Website Generator by B12. Its listing says it can build a website or web app in minutes, and it describes four kinds of work: generating the site, designing it, writing the code and creating the copy, meaning the site's written text. The speed claim comes from the listing itself. The plugin is powered by B12, and the contact address given for B12 is hello@b12.io. The marketplace page includes an "Add to Claude" button.